# How to load `AGENTS.md` alongside `CLAUDE.md` in Claude Code

The built-in agents-md plugin can load both kinds of instruction file at once when its `instructionFiles` option is `claude-md-and-agents-md`.

1. **Choose where to set it.** One route is `/config`, where the row "Project instructions" offers a picker over the option's four values. To set it by hand, use user settings (`~/.claude/settings.json`), `--settings` or managed settings. A project's `.claude/settings.json` will not work, because it is not read for plugin options.

2. **Write the entry.**

```json
{
  "pluginConfigs": {
    "agents-md@builtin": {
      "options": { "instructionFiles": "claude-md-and-agents-md" }
    }
  }
}
```

3. **Match the key to how the plugin runs.** `"agents-md@builtin"` is for the built-in copy. When the mod, whose module is `hooks/register.ts`, runs from its source folder with `claude --plugin-dir mods/agents-md`, the same entry is keyed `"agents-md"`. That folder's `tests/` runs under `claude plugin test <this folder>`.

4. **Wait for the next context.** The change reloads the module. The new mode's files appear in the next context that the engine builds: the next turn after the reload, a new conversation, `/clear` or a compaction.

5. **Watch for a typo.** A hand-typed value that is not one of the four is mentioned once in the transcript and treated as the default, `claude-md-or-agents-md`.

Once the mode is active, every `AGENTS.md` up and down the tree loads beside `CLAUDE.md`. If `CLAUDE.md` is a link to an `AGENTS.md`, or already pulls it in with an `@` import, that file is not loaded a second time. Files are compared by path and then by content.